Grouping verdict requests by conversation is possible when Anthropic supplies a conversation identifier, with three cautions. The value is typed string or null, so it isn't always there. It is opaque and shouldn't be parsed, even when it looks like `22222222-2222-2222-2222-222222222222`. For Claude Code traffic, the client asserts it on a best-effort basis. The field is `session_id`, part of the prompt frame that Inference hooks (Claude Enterprise organizations only) send to an AI security server.